`POST /v1/organizations/users/{user_id}/sign_out`, the beta Admin API sign-out request for Claude Enterprise, performs two extra steps. It clears the record of browsers on which the person chose to skip Claude's two-step verification, so the next sign-in there asks for the second step again. It also removes the push-notification registrations that Claude holds for the person's phones, desktop apps, and browsers. That removal is asynchronous, usually finishing within a minute and taking longer in rare cases. A 200 response confirms neither step.